**Metal's record tools compared by record type**

Metal, a plugin in the Claude marketplace on claude.com, lists its tools by name, and most names combine a verb with a record type. Comparing them shows that the record types do not all receive the same set of verbs. The table covers every record type except workflows.

| Record type | `search_` tool | `list_` tool | `get_` tool |
|---|---|---|---|
| Companies | `search_companies` | `list_companies`, `list_company_tags` | `get_company` |
| Deals | `search_deals` | none | `get_deal` |
| Documents | `search_documents` | none | `get_document` |
| People | `search_people` | none | `get_person` |
| Users | `search_users` | none | `get_user` |
| Teams | none | `list_teams` | `get_team` |
| Lists | none | `list_lists` | `get_list`, `get_list_entries` |
| Activities | none | none | `get_activities`, `get_activity` |

Companies are the only type in the table with all three verbs, and they also have a separate tool for company tags. Deals, documents, people and users follow a shared pattern of one search tool paired with one get tool. People and users are treated as distinct types, each with its own pair.

Teams and lists have no search tool in the Metal listing. Teams have `list_teams` and `get_team`, while lists have `list_lists` and `get_list`, plus `get_list_entries` for the entries of a list. Activities differ from the rest because both of their tools begin with `get_`: the plural `get_activities` and the singular `get_activity`.